To learn why a read-only repository was left out of a session in a Claude Code self-hosted environment (public beta, Team and Enterprise plans), start with the `Skipped` step that the runner posted to the session. If that step mentions the checkout hook, meaning the lifecycle script that replaces the runner's clone and fetch, the explanation is in the runner's log. Search the log for `[runner:warn] checkout hook failed`.